**Did PowerPoint crash or just freeze?**

A help desk technician at a marketing agency gets a ticket that says PowerPoint "died" while Claude for M365 was editing slides. The designer can't say whether the app closed or only stopped responding, and the technician needs to know which before going further.

Windows Event Viewer separates the two cases. The technician gets the time of the problem from the designer, opens Event Viewer, selects Windows Logs, then Application, and looks for events from `POWERPNT.EXE` near that time. An event 1000 at the Error level means a crash, and it names the faulting module. Microsoft Learn states it directly: "The Event ID 1000 with the Error level is the actual application crashing event." The same check works for `EXCEL.EXE`, `WINWORD.EXE` and `OUTLOOK.EXE`.